An infrastructure lead at a film post-production company keeps a checklist for tidying up old encryption keys. One region of a user profile for Claude on Google Cloud's Agent Platform has stopped using a key, and she asks whether she can disable it this afternoon.

The answer depends on the key's `expires_at` time. In the beta Claude API's Google-managed data controls, a `BetaGoogleManagedRetiredKey` is an encryption key that a region has retired. The customer must keep that key usable until `expires_at`.

Retirement by the region therefore does not end her obligation on the spot. If `expires_at` is still in the future, she must not disable the key or otherwise make it unusable. She adds the `expires_at` value to her checklist as the time up to which the key has to keep working.